# What users noticed in Claude Desktop in mid-October 2026

Versions 2.37337.1 (2026-10-13) and 2.42304.0 (2026-10-15) of Claude Desktop carried many administrator changes, but several were visible in daily work.

**Keeping a chat in view.** Version 2.37337.1 added "Open in new window" for chats. A conversation can stay open in its own window beside the main one.

**Editing files in Code.** The editor in the Files pane gained Auto save in that version. Anyone who prefers saving by hand can turn it off from the pane menu.

**Charts and diagrams in artifacts.** On third-party deployments, the `disableNonessentialServices` setting used to turn off Chart.js, Grid.js, and Mermaid in artifacts. Version 2.37337.1 ended that, since the three libraries now come with the app.

**Where computer use saves.** In Cowork on macOS, v2.42304.0 stopped computer use from saving files into hidden or protected folders; Homebrew's folders and shell start-up locations are examples. Computer use also stopped giving documents a hidden or otherwise protected name.

**Remote work that keeps going.** For third-party deployments, v2.42304.0 let SSH sessions carry on across an app restart in the macOS and Linux apps. It also brought automatic recovery to every platform. If Claude Code on the SSH host is lost in the middle of a task while the app is running, the app restarts it and the task continues, and nobody needs to be at the computer.